With a small team and more shortfalls than hours, an AI governance lead has to decide what to fix first after a new law is announced.

Step 4 of the reg-gap-analysis skill, in the AI Governance plugin of Anthropic's claude-for-legal repository, starts from the premise that not every gap is equal and has Claude sort by four criteria. A hard deadline with teeth means an effective date plus active enforcement plus real penalties. Prohibited practice is the second criterion: when a gap is a prohibition rather than a process requirement, it is the first priority regardless of enforcement date. The effort-to-impact ratio recognizes that updating policy language is cheap, while adding human oversight to a deployed system is not. Use case overlap ranks gaps affecting several entries in the use case registry, the company's record of the AI it runs, above gaps that touch only one.